A help desk technician named Marcus gets a puzzling ticket. After an update, an analyst's Windows PC still reaches her old data server from Claude Desktop exactly as before, yet a server she added this morning behaves differently. Nobody changed any configuration.

The cause is the default SSH client for Claude Desktop's SSH remote sessions. With Claude Desktop 4.16336.0 or later, a Windows device uses its OpenSSH client for new hosts by default. Hosts that the device already connects to stay on the built-in client. Her old server is therefore on the built-in client and the new one is on OpenSSH. Versions before 4.16336.0 default to the built-in client for every host.

If Marcus wants both servers on the same client, he sets `sshTransport` to `system-openssh` for OpenSSH or to `builtin` for the built-in client.